**I've administered analytics tools for years, so let me check an assumption: the Zoho Analytics MCP connector can do more than answer questions, but that depends on what it has been allowed to do. Correct?**

That matches how it is described. The Zoho Analytics Cloud listing in the Claude marketplace says of the Zoho Analytics MCP connector, which lets AI assistants work with business data in natural language: "With the required permissions, it can query, analyze, and manage data and analytics resources." Three actions are named there, and managing is one of them, so the listing claims more than querying and analysis. The permission condition opens the sentence and applies to all three actions. The listing does not spell out which permissions those are.